**Suppose my code names one region, `AWS_REGION` names another, and `~/.aws/config` has a third. Which one does the Claude Platform on AWS SDK client use?**

The one in your code. The lookup runs in this order:

1. The client option: `aws_region`, spelled `awsRegion` in TypeScript and PHP, `AWSRegion` in Go, `.region()` in Java and Rust, and `AwsClientOptions.AwsRegion` in C#.
2. The `AWS_REGION` environment variable.
3. `AWS_DEFAULT_REGION`, in every SDK except Java.
4. The AWS config file, in TypeScript and Rust.

Java follows its own path. It reads the environment only when you call `AwsBackend.fromEnv()`, which uses the default AWS Region provider chain, including the AWS config file and EC2 instance metadata. There is no default region, so a client that needs one and finds none fails with an error.